**Each of my eval prompts comes with a chart image that the model has to read. Where does that go so reviewers see it in the hillclimb report?**

Put it in the `attachments` array on the `Example`, the eval row in hillclimb's `state.json` (schema v2). That field is typed `Attachment[]` and holds input artifacts. The report renders them above the first user turn in the transcript view, so a reviewer sees the chart before the prompt.

```json
{
  "id": "chart-03",
  "prompt": "Which month had the highest rainfall?",
  "attachments": [{ "kind": "image", "ref": "inputs/rainfall.png" }],
  "results": { "baseline": [] }
}
```

Files that the model wrote during a run, such as generated plots, belong in the separate `attachments` field of a transcript `Turn`, which renders below that turn's content.